`sales-operations` is an example of a consolidated Agent Skill for Claude. It would replace three narrow Skills: `formatting-sales-reports`, `querying-pipeline-data`, and `updating-crm-records`. The merge should happen only when evaluations of `sales-operations` confirm performance equivalent to the individual Skills it replaces. The same condition governs any merge of narrow Skills into a broader one.